**Dictation in Claude for M365**

Dictation is the Claude for M365 feature that lets a person speak a prompt instead of typing it. It is offered in Claude for Excel, PowerPoint, Word, and Outlook. Two conditions limit who can use it. The Office application must be the desktop version, since Office on the web does not support the feature. The organization must also use direct Claude authentication, which means Claude for M365 is not connecting through a third-party platform such as Amazon Bedrock or an LLM gateway.